**What comes back after deleting a spend limit with the Claude API?**

*I've worked with plenty of REST APIs, so I coded my handler to expect an empty 204 after deleting a spend limit. Is that what Anthropic sends?*

No. A successful request to the beta Delete Spend Limit endpoint (`DELETE /v1/organizations/spend_limits/{spend_limit_id}`) returns HTTP 200 with a JSON body shaped like this:

```json
{
  "id": "id",
  "spend_limit_id": "spend_limit_id",
  "type": "spend_limit_deleted"
}
```

The `type` field is `"spend_limit_deleted"`, which marks the object as a deletion result. `spend_limit_id` holds the ID of the spend limit that was deleted. The third field, `id`, is deprecated and always has the same value as `spend_limit_id`, so have your handler read `spend_limit_id`.